Claude Models on Google Cloud (Anthropic managed) gives every workspace the same inference geo setup: all geos are allowed and `"global"` is the default. The Claude Console displays both settings as read-only, and workspace geo, which governs at-rest storage and endpoint processing, cannot be configured either. US-only inference is therefore requested per call, by setting `inference_geo: "us"` on each request to a Claude 4.6 or later model.